The Prohibitions clause of the Official MCP Registry Terms of Service bars developers of Model Context Protocol (MCP) servers from sharing malicious or harmful content, such as malware. The ban holds even when the sharing is in good faith or for research purposes. Developers also agree not to act with the intent of introducing viruses, worms, defects, Trojan horses, malware or other destructive items. Interfering with or disrupting the Registry (currently in preview) or its associated servers and networks is forbidden, as is defaming, abusing, harassing, stalking or threatening others.